**Should I add cache keep-alives to every Claude API service by default? They seem harmless.**

No. Keep-alives belong to a group of three prompt caching levers, along with pre-warming and a longer cache duration, and all three are billed. They target one specific wait: the first request after a quiet spell. An internal help desk bot that sits idle over lunch and then answers slowly is a candidate. A service with steady traffic gains nothing from them, and neither does one whose cached prefix is short. Confirm from your timing logs that the slow requests follow idle gaps, then time one of the three beside your current setup in the same run.